**Q: A colleague says to "get the noise bar first" before we compare Claude models on cost. What's that for, and do we need new runs?**

The noise bar is how far your eval score moves when nothing about the configuration changes. Two decisions in a model × effort walk need that number: the margin around your quality floor, and the promotion rule for when a passing cell replaces the incumbent (your current best configuration). A cell that passes by less than the noise bar, for example, gets a second run before it is promoted. Measure it before the walk begins. You can rerun the incumbent configuration several times, or skip new runs by computing pass@k over results files you already have.